A new platform administrator, Tomás, has to prepare a quarterly briefing on the AI reviewer that comments on his company's pull requests. Before requesting data from anyone, he wants to know which numbers already exist.

For Claude Code Review, the answer is the analytics dashboard at claude.ai/analytics/code-review. It is divided into five sections:

- **PRs reviewed by Code Review**: a daily count of reviewed pull requests
- **Code Review cost**: spend so far this month, with an amount displayed only when the current month is selected
- **Code Review feedback**: review comments auto-resolved because a developer addressed the issue
- **Code Review findings**: a daily count of findings by severity level
- **Repository breakdown**: per-repository counts with estimated cost and a per-PR view

Tomás can map his slides onto those five. For exact spend he should use the Anthropic bill, since dashboard costs can differ from the invoice.